**Q: I'm new to Claude Cowork, and a colleague mentioned some feature where you'd text Claude from your phone and it would do things on your computer. What was that called, and what did it do?**

Your colleague is describing Dispatch. With Dispatch, you sent Claude a message from your phone, and Claude did the work on your computer. The phone was where you gave the instructions, and the computer was where Claude worked.

You can't pick it up now, though. Dispatch was a limited beta feature, and it has since been retired. For where to work next, read the Claude support article titled "What happened to Dispatch in Claude Cowork" at https://support.claude.com/en/articles/13947068.